**Briefing: getting legal advice before the termination meeting**

*Subject:* the guidance that the `/termination-review` skill, part of Anthropic's employment-legal plugin, gives to users whose configured Role is Non-lawyer and who have not yet had an attorney look at a planned termination.

**Timing.** The skill argues for seeing a lawyer first. Its position is that employment is among the practice areas "where a short consult before the termination meeting consistently outvalues a post-termination claim defense." This is the skill's own assertion, offered to the user as part of its gate message.

**Finding counsel.** Someone who needs an attorney, solicitor, barrister or other authorised legal professional is told to contact the professional regulator and ask for a referral service:

- United States: the state bar
- England & Wales: the SRA or the Bar Standards Board
- Scotland, Northern Ireland, Ireland, Canada, Australia: the Law Society
- Any other jurisdiction: its equivalent body

**Agenda for the consult.** Claude prepares a brief for the meeting, and its final item is a set of questions to put to the attorney. The first asks whether the termination is clean. The second asks whether more documentation should be gathered before going ahead. A third concerns the release, the waiver usually required when severance is paid, and whether it needs specific language. The last asks whether decisional units have to be staggered; a decisional unit matters when several employees are terminated under the same decision or program, because group terminations bring their own release rules.